Long-term debt that matures within 12 months is reclassified to current. Allowances are netted against gross receivables and accumulated depreciation against gross assets, which is called contra account netting, and intercompany balances and transactions are eliminated in consolidation. These three steps lead the list of six reclassifications in `financial-statements`, a skill of the finance plugin that Anthropic keeps in its knowledge-work-plugins GitHub repository.